**The complete integration example for Zoom local recording on Windows**

The complete integration example in the Zoom Meeting SDK local-recording guide for Windows belongs to the partner-built Zoom plugin in Anthropic's knowledge-work-plugins repository. Its `main()` calls `LoadConfig()` and `InitSDK()`, then runs a Windows message loop. On every pass, the helper `IsProcessRunning` looks for `zTscoder.exe`, the encoder Zoom uses to convert a recording to MP4, and `encoderHasStarted` is set to `true` when the process is found.

```cpp
LoadConfig();
InitSDK();

MSG msg;
const std::wstring encoderProcess = L"zTscoder.exe";

while (!g_exit && GetMessage(&msg, nullptr, 0, 0) != 0) {
    TranslateMessage(&msg);
    DispatchMessage(&msg);

    if (IsProcessRunning(encoderProcess)) {
        encoderHasStarted = true;
    }
}
```